**I want to reindex my search every time an agent writes a new memory version in Claude Managed Agents. Webhook for that?**

There isn't one. In Managed Agents (beta), neither individual memories nor memory versions emit webhook events. Memory webhooks cover only the lifecycle of the store that contains them:

| Event | Fires when |
| --- | --- |
| `memory_store.created` | A store is created, by you or by an Anthropic-operated process cloning one of your existing stores |
| `memory_store.archived` | A store is archived |
| `memory_store.deleted` | A store is deleted |

Because of the cloning case, a `memory_store.created` event doesn't always trace back to a request from your own code. These three events can tell you which stores appear and disappear, but not what changes inside one.